**Five minutes early, not after a 401**

Five minutes before expiry is the recommended point at which to renew a Zoom OAuth access token, which lasts 1 hour. Letting a 401 Unauthorized response from the API act as the signal to refresh is the pattern to avoid; in the anti-example below, the refresh comes after the request has already failed. Both the buffer and the warning come from the token-lifecycle guide that ships in the OAuth skill of the partner-built Zoom plugin in anthropics/knowledge-work-plugins.

```javascript
// ❌ Wait for 401 error
try {
  await makeAPIRequest(token);
} catch (err) {
  if (err.status === 401) {
    await refreshToken(); // Too late!
  }
}
```